A library-catalog service in Java answers patrons' questions by letting Claude search holdings. The developer wants each step pushed to the kiosk screen as it is produced, and wants the resources for each step cleaned up properly.

The Claude Java SDK provides `BetaToolRunner`, a beta helper that runs tools when Claude calls them and manages the conversation. Calling `runner.streaming()` on it gives one `StreamResponse<BetaRawMessageStreamEvent>` per turn. Every `StreamResponse` must be closed after use, and a try-with-resources block does that.

```java
for (StreamResponse<BetaRawMessageStreamEvent> stream : runner.streaming()) {
    try (stream) {
        stream.stream().forEach(event -> IO.println("event: " + event));
    }
}
```

The `runner` comes from `client.beta().messages().toolRunner(...)`, given a `MessageCreateParams` with the search tool added through `.addTool(...)`. The `for` loop moves through turns, `stream.stream()` supplies the events of the current turn, and `try (stream)` closes that turn's response when the block exits.